**Does sharing a Claude Code session reveal which integrations or extensions I have?**

Partly, yes. A link to a shared Claude Code cloud session or Remote Control session shows recipients some of your setup. They can see the names of the connectors that Claude used during the session. They can also see the names and descriptions of any connectors, skills and plugins that Claude looked up. So the exposure goes beyond what Claude actually used: a lookup is enough to put a name and description in front of recipients. If one of your skills or plugins has a name or description that you would rather not show, check the session's tool calls for it before sharing, and keep the session **Private** if it appears.